An alert script written by Lena, a site reliability engineer, keeps announcing that the code server's address was changed. It fires whenever an edit record contains a host name, yet the address has stayed the same for months.

The script misreads one field in the Compliance API activity feed. In a `ghe_configuration_updated` activity from `GET /v1/compliance/activities`, which records an admin's update to a GitHub Enterprise (GHE) configuration, `hostname` is the hostname of the GitHub Enterprise instance. That value is immutable and is included only for context, so its presence signals no change. It differs from fields like `port`, which is recorded with `previous_port` when the port changed.

Lena should remove the host name rule and use `hostname` to label her alerts with the affected instance. The field is optional and can be null, so the script needs to handle a missing value.